A fitness-coaching app needs a small operations script that checks the agent backlog and cancels stuck jobs. The developer's first thought is to reuse the key his workers already hold and run the script beside them.

Both choices are wrong for Claude Managed Agents self-hosted environments. The `stats` and `stop` methods under `client.beta.environments.work.*` are control-plane calls. They authenticate with an API key sent as `x-api-key`, not with the environment key that workers use to poll for work, and they carry the `managed-agents-2026-04-01` beta header.

Location matters as much as the credential. The agent's tool calls execute on the worker host, so setting `ANTHROPIC_API_KEY` there exposes an organization-scoped credential to those tool calls. The script belongs on a different machine, such as an admin server that runs no worker, with the API key set only there.